**A run that goes quiet after a tool call**

An architect's drawing-index tool starts Claude on a folder of files, prints a few events, and then seems to wait. The developer's Python loop only displays events and never replies to any.

The likely cause is in the Claude Managed Agents tool configuration. In an `agent_toolset_20260401` entry, `default_config` holds the settings that cover the whole built-in toolset:

```python
tools=[
    {
        "type": "agent_toolset_20260401",
        "default_config": {"enabled": True, "permission_policy": {"type": "auto"}},
        "configs": [
            {"name": "web_fetch", "enabled": False},
            {"name": "web_search", "enabled": False},
        ],
    },
]
```

Here `enabled` switches the toolset on and `permission_policy` is `auto`. With `auto`, a tool call can pause for approval, so the loop that streams session events has to answer those pauses. If nobody is watching the run, it answers `deny`, and it should never answer `allow` to every paused call.